**Q: I keep looking for `.ToParam()` on Claude's response blocks in C# so I can reuse them in my next beta request. Am I missing a `using` directive?**

No import will supply it, because the Anthropic C# SDK has no `.ToParam()` method. Direct assignment doesn't work either: `BetaContentBlock`, the type of the blocks in a beta response, is not assignable to `BetaContentBlockParam`, the type that a beta request expects for content blocks.

The conversion goes through the block's JSON. Pass a response block's `Json` property to the param constructor:

```csharp
var param = new BetaContentBlockParam(block.Json);
```

Here `block` is a `BetaContentBlock` from `BetaMessage.Content`. Both types belong to `Anthropic.Models.Beta.Messages`, the namespace used with `client.Beta.Messages.*`.